**Choosing Between Claude Haiku 5.5, Claude Haiku 4.5 and Claude Sonnet 4.6**

A team picking a model on the Claude API for bulk work should start with Claude Haiku 5.5. It is the current Haiku, the fast and inexpensive option for jobs that run at high volume and need low latency, such as classification, routing, extraction and sub-agent tasks. It replaces Claude Haiku 4.5 in that role.

| | Claude Haiku 5.5 | Claude Haiku 4.5 | Claude Sonnet 4.6 |
|---|---|---|---|
| Position | Current Haiku | Previous-generation Haiku, still served | Previous-generation Sonnet |
| Context window | 1M | 200K | 1M |
| Max output | 128K | 64K | 128K |
| Thinking | Adaptive only, on by default | Manual extended thinking with `budget_tokens` | Supports adaptive (recommended) |

**If inputs exceed 200K tokens or outputs exceed 64K**, Claude Haiku 4.5 cannot handle the request. Claude Haiku 5.5 and Claude Sonnet 4.6 both offer the larger limits.

**If cost is the deciding factor**, check prompt length, because Claude Haiku 5.5 has two price tiers. Prompts of 100K tokens or fewer cost $0.10 per million tokens (MTok) of input and $0.50 per MTok of output. Longer prompts cost $0.50 and $2.50, five times as much on each side.

**If you want to tune requests with `effort`**, Claude Haiku 4.5 is ruled out, since it has no such parameter. Claude Haiku 5.5 takes values from `low` through `max` and uses `medium` when none is given.

**If existing code depends on `budget_tokens`**, it continues to work on Claude Haiku 4.5, which remains available. Moving to Claude Haiku 5.5 means replacing that manual setting.